`WithOptions` in the Anthropic C# SDK receives a lambda that takes the options and returns modified ones. A C# `with` expression is one way to construct the result. This example changes `BaseUrl` and `Timeout` before calling the Claude API, where `client` is an `AnthropicClient` and `parameters` is a `MessageCreateParams`.

```csharp
using System;

var message = await client
    .WithOptions(options =>
        options with
        {
            BaseUrl = "https://example.com",
            Timeout = TimeSpan.FromSeconds(42),
        }
    )
    .Messages.Create(parameters);
```